**Q: We restrict models in Claude Code with `availableModels` and allow `"opus"`. Now I'm mapping Opus versions to Bedrock ARNs with `modelOverrides`. Will the allowlist start blocking them because an ARN doesn't look like "opus"?**

No. The two settings work alongside each other. Claude Code evaluates the `availableModels` allowlist against the Anthropic model ID, not against the override value that ends up being sent to the provider. If `claude-opus-4-7` is mapped to an application inference profile ARN, the check looks at `claude-opus-4-7`, so your `"opus"` entry continues to match. You don't need to add those mapped ARNs to the allowlist to keep the versions available.